**When an omitted key overrides device management's SSH engine**

Suppose device management tells Claude Desktop on 3P to use the `builtin` SSH engine, while the Admin Console or a bootstrap server delivers configuration that says nothing about the engine. The device management value is overridden anyway, because omission from that delivered configuration does not preserve it. Administrators avoid this by repeating the setting everywhere they manage configuration. The key concerned is `sshTransport`, which chooses between the device's OpenSSH program and the app's built-in SSH library for Code.